Every night a podcast network turns transcripts into show notes with Claude Fable 5.1, and its finance lead assumes that the newer model must carry a higher rate. The rate is lower: Claude Fable 5.2 costs $8 USD per million input tokens and $40 USD per million output tokens. Claude Fable 5.1 costs $10 USD for input and $50 USD for output at the same volumes.

Suppose the network uses 30 million input tokens and 4 million output tokens in a month. At those rates, Claude Fable 5.1 comes to $300 plus $200, or $500 USD. The same token counts on Claude Fable 5.2 come to $240 plus $160, or $400 USD. The comparison holds token counts equal, so the team should measure real usage after switching the model ID:

```python
model = "claude-fable-5-1"  # Before
model = "claude-fable-5-2"  # After
```